The Admin API on Claude Platform is the programmatic alternative to configuring Workload Identity Federation (WIF) by hand in the Claude Console. It fits when the federation configuration should be kept in infrastructure as code, provisioned from CI, or reproduced across organizations. One federation rule created in the Console is enough to begin: it grants a single trusted workload the `org:admin` scope, and that workload can then manage federation issuers and every workspace-scoped federation rule through the API.